**Q: I'm writing a nightly job that loops over all our Claude Enterprise plugins and fetches the versions of each. How fast can I go, and does each endpoint get its own allowance?**

List Plugin Versions (`GET /v1/organizations/plugins/{plugin_id}/versions`) is limited to 300 requests per minute, and that allowance is not per endpoint. All `GET` requests and validation requests in the Claude Plugins API share it. The limit is counted for the organization the key was created in. If the key has no organization of its own, the parent organization's allowance is the one that applies. Other scripts making Plugins API `GET` or validation calls against the same organization's allowance draw from the same 300 per minute, so pace the job with them in mind.